The Mapbox connector for Claude can be used to build a dispatch dashboard, according to its Claude marketplace listing. Such a dashboard puts technicians and the day's jobs on one map. It assigns each job to whoever can actually get there fastest, judged by real drive time, and it draws every route on the map.